Locating files and locating text are separate tasks for an agent in Claude Managed Agents. To find the files that match a pattern, such as those sharing an extension, the agent uses fast matching with glob patterns, which the `glob` tool provides. To find where a phrase or function name appears, it needs a text search with a regex pattern, which is what `grep` does. The prebuilt toolset `agent_toolset_20260401` includes both.